**`authorization_servers` in a cross-host connector setup**

`authorization_servers` lists the host of the OAuth authorization server for an MCP (Model Context Protocol) server. When that host differs from the MCP server's host, Claude works in two rounds: it discovers protected resource metadata from the MCP server, then sends further discovery requests to the listed host. If the listed host sits behind a different CDN or web application firewall (WAF), it must also be reachable from Anthropic's egress range, the outbound IP addresses that Claude's requests come from.